An administrator can close only some of the ways that personal settings loosen the Claude Code sandbox. Running commands outside it through `sandbox.excludedCommands`, or widening writable paths through `sandbox.filesystem.allowWrite`, stays within an engineer's reach, because these and most similar settings lack a managed-only lock. Six switches can be held off, though, by giving them the value `false` in managed settings, which an engineer's own files can't override. Four sit directly under `sandbox`: `enableWeakerNestedSandbox`, `enableWeakerNetworkIsolation`, `allowAppleEvents` and `allowNestedUserNamespaces`. Two sit under `sandbox.network`: `allowAllUnixSockets` and `allowLocalBinding`.